The `docker-memory/` demo, one of the Claude Managed Agents self-hosted sandbox examples in Anthropic's claude-quickstarts repository, never lets the environment key (the credential the host uses to poll the work queue) enter a container. Each container authenticates with a per-session token instead. As a result, a session cannot reach another session's work or another session's memories.